A developer at a logistics firm is about to build an integration on the Compliance API, which is available for Claude Enterprise plans. A colleague says that some employees hold temporary conversations that leave nothing in their chat history, and guesses that the integration will never see those.

The guess is wrong. Those conversations are incognito chats, started with the ghost icon and saved neither to chat history nor to Claude's memory. Incognito chats are included in the Compliance API, so the developer should design the integration with them in mind.

Plan and retention both matter here. The Compliance API is listed for Enterprise plans, and incognito chats are retained for 30 days for safety, or longer in accordance with the organization's data retention policy.